`CLAUDE_CODE_DISABLE_UNCHECKED_ACTIONS_ERROR` is the opt-out for a behavior change in Claude Code 2.1.337. In that release, `claude -p` and SDK runs were changed to end with `is_error: true` and exit code 1 when auto mode, which applies a safety check to actions, could not check an action. Setting the variable to 1 opts out of this error ending:

```
CLAUDE_CODE_DISABLE_UNCHECKED_ACTIONS_ERROR=1
```